The finance lead at a startup watches the team's Apollo credit balance closely. A new hire is about to run lead searches from Cowork, and she wants to know whether credits will be spent without anyone seeing the number.

The `/apollo:prospect` skill in the Apollo plugin for Claude Code and Cowork includes a credit warning at step 5, where top leads are enriched with `mcp__claude_ai_Apollo_MCP__apollo_people_bulk_match`. The instruction to Claude reads:

> **Credit warning**: Tell the user exactly how many credits will be consumed before proceeding.

The skill asks for an exact count, given before the enrichment takes place, so the new hire learns the cost ahead of the spend. Afterward, the summary under the lead table also reports how many credits were consumed.